Wanting data removed after using a Claude API feature that is not eligible for zero data retention (ZDR) means starting a conversation about deletion options with Anthropic. Being unsure whether your organization has a legacy zero data retention (Legacy ZDR) arrangement at all can be settled by checking your contract terms or by asking Anthropic. In both situations the person to reach is your Anthropic account representative.